**Q: I heard the Gusto plugin for Claude has something for the R&D tax credit. Is that true?**

It is. The Gusto plugin, which connects Claude to a Gusto account to query and analyze payroll and people data, includes two tools for the R&D tax credit. One is `check_rd_credit_qualification`, named for checking qualification for the credit. The other is `calculate_rd_tax_credit`, named for calculating the credit. Both write R&D as `rd`, but the wording differs slightly: the calculation tool has `rd_tax_credit` in its name, while the qualification tool has `rd_credit`. Both appear in the tool list on the plugin's Claude marketplace listing.